The Product Counsel Practice Profile is the configuration document written by the cold-start-interview skill of the product-legal plugin, part of Anthropic's claude-for-legal GitHub repository. It is saved as a plain-text file that the user can read and edit directly:

```
~/.claude/plugins/config/claude-for-legal/product-legal/CLAUDE.md
```

The template has eleven sections, in this order: Who we are, Who's using this, Available integrations, Outputs, Launch review process, Review framework, Risk calibration, Marketing claims, Escalation, Connected systems and Seed reviews.